**How to go from workout data to a scheduled plan with athletedata**

These steps follow the capabilities that the athletedata plugin's listing in the Claude marketplace describes.

1. **Review what has already been done.** Ask Claude about a recent workout. The listing says that every workout is available in detail, including laps, heart rate, power and pace, and zones. It also covers personal records, FTP (functional threshold power), VO2max (maximal oxygen uptake) and power or pace curves.

2. **Request the next piece of training.** The request can be for a single session or for a full training plan. According to the listing, Claude builds structured workouts in your own zones.

3. **Have it sent to the watch.** Four watches are named as destinations: Garmin, COROS, Suunto and Apple Watch. The listing states that the workout goes straight to the device, ready to start with one tap. The plugin's tools also include one named `delete_workout_from_watch`.

4. **Arrange the week.** In intervals.icu and TrainingPeaks, Claude can schedule workouts and move them. Training can also be added to your Google Calendar.

5. **Handle strength work in Hevy.** Through the plugin, Claude can create strength routines there and log workouts.

6. **Record food.** Logging meals is among the actions that the listing assigns to Claude through athletedata.